**Q: Our engineers keep plugins in Git, but the finance team builds little one-off ones too. For our Claude Enterprise org, should we sync from a repo or upload ZIPs?**

Probably both, since Claude Team and Enterprise organizations can run a synced marketplace and a manual one side by side. GitHub or GitLab sync (GitLab is in beta) suits plugins kept in version control with CI/CD, plugins that several developers work on, and cases where updates should propagate automatically. That describes your engineers. Manual upload of plugin ZIP files suits quick prototypes and one-off tools, plugins made by non-engineering teams, environments with no GitHub or GitLab access, and trying out a plugin before adding it to a synced repo. Your finance team's tools fit there.